**Q: What happens when my MCP client and the server are on different protocol versions? How do they agree on one?**

In Model Context Protocol (MCP) version `2026-07-28`, the client states its version on each request and the server either accepts or rejects it. The `io.modelcontextprotocol/protocolVersion` field in the request's `_meta` declares the version that the client is speaking on that request.

A server that doesn't support the requested version rejects the request with an `UnsupportedProtocolVersionError`, which lists the versions that it does support. The client then retries with a version that both sides support.

To find out ahead of time, the client can call `server/discover` and read `supportedVersions` in the response, for example `"supportedVersions": ["2026-07-28"]`. That array lists the versions the server accepts.